**A script that answers its own approval tool**

A script can supply the answer to a custom tool call without any person involved. This is possible in every type of environment, provided one of the script's calls can use a suitable credential. A result that reads "approved" is then no evidence that someone agreed. With async tools in Claude Managed Agents (beta), the credential that matters is one the API accepts for `user.custom_tool_result`.